**Where do the refresh token, scope and client secret go in a new vault credential?**

A token endpoint, a client ID, a scope like `"channels:read chat:write"`, a refresh token and a client secret all travel together when Java code creates an MCP OAuth credential in a Claude Managed Agents vault (beta), where MCP server credentials are kept. The secret has its own method, `clientSecretPostTokenEndpointAuth`. The Anthropic Java SDK class that collects the group at creation time is `BetaManagedAgentsMcpOAuthRefreshParams`.

```java
.refresh(BetaManagedAgentsMcpOAuthRefreshParams.builder()
    .tokenEndpoint("https://slack.com/api/oauth.v2.access")
    .clientId("1234567890.0987654321")
    .scope("channels:read chat:write")
    .refreshToken("xoxe-1-...")
    .clientSecretPostTokenEndpointAuth("abc123...")
    .build())
```